**Inviting a coworker from your company's other Claude organization**

A coworker in another organization under your company's parent organization won't appear as a suggestion in an artifact's Share menu. Type their complete work email at a company-verified domain. On Enterprise plans (beta), this works while "Email invitations outside your organization" is off, provided an Owner enabled "Email invitations within your parent organization." If that's the only setting permitting invitations, look for the label "Within your parent organization." Other addresses get: "Your organization only allows inviting people with an email address at your company. Check the address, or ask your admin."